`web_search_20250305` is the `type` value in a Claude API tool definition for web search, a server tool that Anthropic executes. In the Python SDK the declaration looks like this:

```python
tools=[{"type": "web_search_20250305", "name": "web_search", "max_uses": 10}]
```

If the response comes back with `stop_reason` equal to `pause_turn`, meaning the API paused its server-side loop on a long-running turn, the continuation request must carry this same `tools` value again.